# Canceling and deleting a Message Batch in the Claude API: a comparison

The Claude API has two separate operations whose names sound alike: canceling a Message Batch and deleting one. A Message Batch is a set of Message creation requests submitted together, and both operations identify it through the `{message_batch_id}` segment of the path.

| | Cancel a Message Batch | Delete a Message Batch |
|---|---|---|
| HTTP method | `POST` | `DELETE` |
| Path | `/v1/messages/batches/{message_batch_id}/cancel` | `/v1/messages/batches/{message_batch_id}` |
| Action | Initiates cancellation of the batch | Deletes the batch |

Cancellation comes with a time condition. A batch can be canceled at any point before its processing ends. The request starts a process that passes through an intermediate stage: once cancellation is initiated, the batch moves into a state called `canceling`. While the batch is in that state, the system may still complete requests that are in progress and cannot be interrupted, and it finalizes the cancellation after that.

Cancellation also shows up in the outcomes of individual requests. Each request's processing result is a `MessageBatchResult`. When processing was not attempted, that result gives the reason, and cancellation is one such reason, with expiration as another. The same result holds a Message output when processing succeeded and an error response when processing failed.

Deletion uses no extra path segment. The client sends the `DELETE` method to the batch's own path, and the endpoint deletes that Message Batch. Cancellation, by contrast, is a `POST` to a path ending in `/cancel`.